**How to read three kinds of type definition in the Claude Messages API**

Type definitions in the Claude Messages API follow a few recurring patterns. Citations, cache misses and compaction errors each illustrate one.

**1. For an object with a setting, look for a default or an "optional" marker.** `CitationsConfig` has one field, `enabled`, which is a boolean with `false` as its default. The related `CitationsConfigParam` has a boolean `enabled` too, and there the field is optional.

```json
{ "enabled": true }
```

**2. For a union, count the alternatives.** A union lists types joined by "or", and a value is one of them:

```
CacheMissReason = CacheMissModelChanged or CacheMissSystemChanged or CacheMissToolsChanged or 3 more
```

Three named types and three more give `CacheMissReason` six members in total. Code that handles only the model, system and tools cases therefore covers half of the union.

**3. For an object with a fixed code, match the exact string.** The API has nine compaction error-details objects, and each one carries an `error_code` with a single permitted value. `CompactionUnavailableErrorDetails` looks like this:

```json
{ "error_code": "compaction_unavailable" }
```

The other eight codes can be grouped by their wording. Two mention a block: `compaction_block_ambiguous` and `compaction_block_misplaced`. Two end in "mismatch": `compaction_content_mismatch` and `compaction_tool_changes_mismatch`. The remaining four are `compaction_incomplete_turn`, `compaction_nothing_to_summarize`, `compaction_signature_invalid` and `compaction_too_many_tool_references`. Each object's name spells out its code, so `compaction_signature_invalid` belongs to `CompactionSignatureInvalidErrorDetails`.